**Q: How can I tell who sent an event into a remote session when I read its transcript with the Claude Compliance API? My parser crashed on an entry with no sender at all.**

Look at `delivery.sender` on entries whose `delivery.type` is `poll_event` (an event delivered to the session). The sender has one of five types:

- `slack_user`, with `user_id`
- `slack_bot`, with `bot_id`
- `subscribed_source`, with `name`
- `server`, meaning the server itself sent the event
- `unknown`, a sender that this API version does not describe yet

Your crash comes from a legitimate case. `sender` is null whenever the server recorded no single sender, which happens for a wake-up, reactions from several people, or some bot posts. Check for null before you read `sender.type`.